A chat program written in C# against the non-beta Claude API refers to a model, to user and assistant messages, and to content. The Anthropic C# SDK has types for each: `Model` for the first, `UserMessageParam` and `AssistantMessageParam` for the messages, `ContentBlock` and `TextBlock` for content. Calls through `client.Messages.*` get all of them from `Anthropic.Models.Messages`, while the client class needs its own import.

```csharp
using Anthropic;                 // AnthropicClient
using Anthropic.Models.Messages; // non-beta conversation types
```